**Skip all approvals**, the permission mode in Claude Desktop on 3P (20.3155.0 or later) that removes most prompts from a task, still respects the administrator's `toolPolicy`, the per-tool settings for a managed MCP server. A tool set to `"blocked"` remains blocked. A tool set to `"ask"` still triggers a prompt, and so does a tool that the user marked **Always ask**. Claude also asks before it uses a built-in connector's write tool that has no policy entry.